**Android-MCP: a bridge between AI agents and Android devices**

Android-MCP is a lightweight, open-source MCP (Model Context Protocol) server for the Android operating system. It appears in the Claude marketplace, where its listing carries an "Add to Claude" option. Its role is that of a bridge, with an AI agent on one side and an Android device on the other.

The marketplace listing says that Android-MCP lets LLM agents, meaning agents driven by a large language model, perform real-world tasks on a device. It gives three examples: app navigation, UI interaction and automated QA (quality assurance) testing. The listing also names two approaches that the server does not rely on, traditional computer-vision pipelines and preprogrammed scripts.

The feature that the listing calls "Native Android Integration" describes how the server reaches the device. Android-MCP interacts with UI elements, the parts of an app's user interface, by two means. One is ADB, the Android Debug Bridge. The other is the Android Accessibility API.

An agent acts through a set of pre-built tools for mobile automation, which cover gestures, keystrokes, capture and device state, among other things. The listing names nine tools:

- Click
- Snapshot
- LongClick
- Swipe
- Type
- Drag
- Press
- Notification
- Wait